For $4,000, one funder prospecting platform produced 3,000 matches and no meaningful way of filtering them. The buyer, Justin Steele, judged the tools on offer to be unhelpful or prohibitively expensive, and remarked, "Structuring unstructured information is AI's superpower." He was raising money at a point when hundreds of families were waiting for trips and only $30,000 was in the bank. The organization was Outdoorithm Collective, the nonprofit he co-founded in 2024 to connect urban families with nature experiences, before he started Kindora.